**Q: I've got a default config on the agent toolset of my `anthropic_beta_bedrock_agent`. My understanding is that if I turn one tool off individually, the individual setting wins over the default. Is that right?**

Yes. In the Anthropic Terraform provider, that resource describes a Managed Agents agent on Amazon Bedrock, and `default_config` under `tools.agent_toolset_20260401` is the default configuration for all tools in the set. A `grep`, `read` or `web_fetch` entry in `configs` can carry its own `enabled` Boolean. That value decides whether the tool is enabled and available to Claude, and it overrides the `default_config` setting. This override turns off `web_fetch` whatever the default says:

```terraform
tools = [{
  agent_toolset_20260401 = {
    configs = [{ web_fetch = { enabled = false } }]
  }
}]
```